**Webhook delivery (`events/subscribe`) in MCP Events**

Webhook is the delivery mode of the Model Context Protocol (MCP) Events extension in which the client registers an `https` callback URL with `events/subscribe` and the server POSTs signed events to it. SEP-3415 (created 2026-10-05, Final) describes its benefit as low latency without a held connection. Two conditions apply. The server must be able to make outbound HTTP requests, and the client, or a proxy acting for the client, must expose an endpoint the server can reach.